**Does "ZDR eligible" on Claude's bash tool hold unconditionally, whatever model I pick?**

It comes with a condition. The bash tool on the Claude API is eligible for zero data retention (ZDR), but restrictions apply to Covered Models, so the eligibility shouldn't be read as a blanket statement for every model. Check whether the model you plan to call is a Covered Model before relying on it. The tool itself is client-side and runs in your own environment: Claude returns a `tool_use` block naming a command, your application executes it in a bash session that it owns, and the output goes back to Claude in a `tool_result` block.